**Finding a request to review an organization's ban**

If an organization has been banned and one of its members requests a review of that ban from Anthropic, the request is logged as a compliance activity. It can be read through the Claude API at `GET /v1/compliance/activities`, which lists compliance activities for the authenticated tenant page by page. The record to look for in the `data` array is an `OrgBanAppealSubmitted` object, whose type string is `org_ban_appeal_submitted`.